On a read-only file system, in an immutable directory, or in another user's unwritable directory, bubblewrap could not create a placeholder to mount over, and the sandboxed command is equally unable to create the denied path, so the placeholder is skipped. The gap is that an owner, an administrator or a remount may lift the refusal mid-run, letting that command create the path. Directories the user owns and could reopen with `chmod` still get one. Anthropic Sandbox Runtime (srt) applies this logic to absent `denyWrite` paths on Linux.